`meeting.started` and `meeting.ended` are the Zoom WebSocket events triggered when a meeting begins and when it ends. In the partner-built Zoom plugin's event reference, the sample `payload.object` for `meeting.started` has `id`, `uuid`, `host_id`, `topic`, `type`, `start_time` and `timezone`. The sample for `meeting.ended` has `id`, `uuid`, `host_id`, `topic`, `start_time`, `end_time` and `duration`, as shown here:

```json
{
  "event": "meeting.ended",
  "payload": {
    "account_id": "abcD3ojkdbjfg",
    "object": {
      "id": 1234567890,
      "uuid": "abcdefgh-1234-5678-abcd-1234567890ab",
      "host_id": "xyz789",
      "topic": "Weekly Team Sync",
      "start_time": "2024-01-25T10:00:00Z",
      "end_time": "2024-01-25T11:05:00Z",
      "duration": 65
    }
  }
}
```